**Sample wording for a tool-safe summary prompt**

*First time customizing compaction on Claude's Messages API. My requests define tools. What should the summary prompt actually say?*

This text works as the `instructions` value for threshold compaction (beta), the feature that summarizes older context once input tokens reach your trigger:

```text
Summarize the transcript inside <summary></summary> tags. Include relevant information in the summary for continuing the task in the next context window. Do not call any tools while writing this summary; respond with text only.
```

The final sentence addresses a known failure: when a request includes `tools`, a tool is occasionally called during the summarization step, and the `compaction` block comes back with `content: null`. The earlier sentences set the output format and ask for what the task needs next. Message threads don't accept `instructions`, so the prompt can't be used there.